**Planning memo: sizing a move from the Claude Agent SDK to Claude Managed Agents**

*To the platform team.* Our release-notes agent runs on the Claude Agent SDK in a process that we operate. Claude Managed Agents (beta) would run the loop on Anthropic's infrastructure. The work splits into three tickets.

**Ticket 1: server-side setup.** Create an environment with the networking and runtimes the agent needs. Port the system prompt and the tool selection into an agent definition. Both are created once and reused across sessions.

**Ticket 2: session creation.** A session replaces our loop and stores history server-side. The Python prototype calls `client.beta.sessions.create()`. Our Java service would call `client.beta().sessions().create()`, a form that Rust shares. Other teams who adopt the agent would use `client.Beta.Sessions.New()` in Go, `client.Beta.Sessions.Create()` in C# or `$client->beta->sessions->create()` in PHP. For manual checks, `ant beta:sessions create` and `POST /v1/sessions` do the same job.

**Ticket 3: behavior that we must now write ourselves.** This is the cost of handing over the loop.

- We cap runs with `max_turns` today (`maxTurns` in the TypeScript SDK). After the move, our client keeps its own count of turns.
- Editors approve an outline through plan mode. The replacement is a planning-only session, followed by a second session that carries out the plan.
- Our slash commands and output style have to be applied by the client, either to the text before it goes out as a `user.message` event or to the reply after an `agent.message` event comes back.

**Exit criterion.** A test session runs before any production traffic is pointed at the new flow. Should we later deploy on Amazon Bedrock, its own Managed Agents guidance must be read first, since parts of the general migration don't apply there as written.